**Falling back to defaults when a plugin's config is absent**

So that a Claude Code plugin command can use default settings when `config.json` is missing from the plugin, the command can first print "exists" or "missing" from a shell test and let Claude act on the result. The frontmatter line `allowed-tools: Bash(test:*), Read` permits both the test and the later read, and `${CLAUDE_PLUGIN_ROOT}` supplies the plugin's absolute path.

```markdown
!`test -f ${CLAUDE_PLUGIN_ROOT}/config.json && echo "exists" || echo "missing"`
```

If the file is present, the command loads `@${CLAUDE_PLUGIN_ROOT}/config.json`. The plugin-dev plugin's command-development reference recommends this check under the heading "Validate file existence".